`/people-report` is the slash command that runs the people-report skill in the human-resources plugin of Anthropic's knowledge-work-plugins repository. Its usage line is:

```
/people-report $ARGUMENTS
```

The argument names the kind of report wanted. The skill's argument hint reads `<report type — headcount, attrition, diversity, org health>`, so those four values are the choices offered.